**Direct telemetry export after sign-out from the Claude apps gateway**

Direct export, in which a Claude apps gateway managed policy sets `OTEL_EXPORTER_OTLP_ENDPOINT` so that Claude Code v2.1.265 or later sends telemetry straight to a collector, lasts only while the developer stays signed in to that gateway. Signing out ends the exports, and so does signing in to a different gateway. Claude Code discards every batch still pending at that point instead of delivering it.